**Q: I've built plenty of tool loops on the Messages API. If Claude calls my tool from sandbox code with programmatic tool calling, I figure the calls stop coming to my process. Correct?**

No, they still reach you. With programmatic tool calling on the Claude developer platform, you mark one of your own tools with `allowed_callers`. Claude can then write one piece of Python that calls the tool many times from the sandbox, instead of making a trip through the model for each call. Those calls arrive at your process as ordinary `tool_use` blocks, many at once.

What changes is what the model sees: only what the script prints goes back to it. The Building blocks workshop in `anthropics/cwc-workshops` demonstrates this in `02_programmatic_tools.py`.